The Claude Console's Billing page (`platform.claude.com/spending/billing`) handles two jobs for Claude API customers: buying credits and managing payment methods. Standard accounts can pay with major credit cards, and all payments are in USD. Invoicing and other payment methods are something that enterprise customers can arrange.